A sales prospect tells the maker of a veterinary appointment-note summarizer that clinics would pay more for an "advanced mode." In it, clinic staff could rewrite how Claude behaves and tick boxes for which lookups it may run. It would be off by default. The developer wants the product to stay non-promptable on Claude Platform, a classification that depends on limits the product enforces.

Advanced mode conflicts with the guardrail that limits instructions: write every instruction yourself. End customers shouldn't be able to do any of these things:

- change the system prompt
- choose Claude's tools
- add "custom instructions"

The rule applies even when the control is only an option, so leaving it off by default doesn't help. To follow the guardrail, the developer keeps authorship of the prompt and the choice of tools inside the company and leaves the mode out.